The `mcp-tunnel` Secret holds the certificate authority (CA) key that renews the server certificate of a Claude Enterprise MCP tunnel on Kubernetes, so installs that use a setup token or your own CA must keep it. It isn't the only protected Secret. Don't delete `tunnel-connect` on any install, and don't delete `tunnel-ca` or `tunnel-tls` while `values.yaml` names it, as `caSecret: tunnel-ca` or `serverCertSecret: tunnel-tls` does in the `certificates` block.